A subtitle-translation pipeline submits a job, connects to listen for progress, and waits for the signal that work has begun. Some jobs hang in "submitted" until a watchdog kills them, even though the translation was produced.

The event stream of a Claude Managed Agents session, `GET /v1/sessions/{id}/events/stream`, delivers only events that occur after it is opened. It does not replay current state or historical events. When the `user.message` goes out first, anything emitted before the connection opens never arrives on that stream, and this includes fast status transitions such as `session.status_running`.

The pipeline should open the stream and only then call `POST /v1/sessions/{id}/events`. When a worker has to attach late, for example after picking up another worker's job, it reads the earlier events by listing them with `GET /v1/sessions/{id}/events`.